**Questions and answers: saving Claude API thinking blocks in a database**

*What has to be stored?* A thinking block holds Claude's reasoning step along with a `signature`. Save every block of each assistant turn, in order, with the complete signature. Include `redacted_thinking` blocks.

*Our signature column shortened long values. What happens on replay?* The Claude API answers with ``Invalid `signature` in `thinking` block``. The same message appears when a signature is altered or sent empty. Widen the column so that the whole value fits. For streamed responses, let the SDK's helper assemble the message, which keeps the `signature_delta` event from being lost.

*We saved only the thinking text. Can we construct a new block from it?* No. Thinking blocks can't be authored by hand, and one rebuilt without a signature fails with `messages.{i}.content.{j}.thinking.signature: Field required`. The block to send is the one that the response delivered.

*Our query returned the blocks of an old turn in a different order, yet the error mentions the "latest assistant message." Why?* The wording is narrower than the check. The error saying that `thinking` or `redacted_thinking` blocks "cannot be modified" can concern any assistant turn. Editing a block, reordering blocks, or dropping one from a run of blocks causes it. Return each assistant turn exactly as it arrived.

*Can past reasoning go into a user turn as context?* No. That yields ``thinking blocks may only be in `assistant` messages``, and the block must go back to the assistant message where it originated.

*How do these failures look in logs?* Each one is a 400 response of type `invalid_request_error`.